`workspace_ids` is the optional array inside a Claude API telemetry destination's `workspaces` object, used with the `include` and `exclude` types. It holds workspace IDs in the form `wrkspc_...`, up to 100 in one request, and a repeated ID is added only once. When you create a destination with `POST /v1/organizations/telemetry_destinations`, omitting the array gives an empty starting list. If the API refuses any one of the IDs, no destination is created.

```json
{
  "workspaces": {
    "type": "include",
    "workspace_ids": ["wrkspc_..."]
  }
}
```